**Avoiding duplicate server tool runs during fallback recovery**

Running server tools twice is a hazard to watch for when the Claude API has rejected a credit token and an application tries again. Server tools are tools that run on the server side, and recovery code for a request that uses them should not trigger a second run. The Claude Platform pattern designed around this constraint is stepping down through simpler retries after a rejected fallback credit retry.